Each Monday, Yuki pastes the same page of formatting rules into Claude before asking for her clinic's staff newsletter. She would rather save those rules once, but when she opens the **Add** menu she sees nothing with the word she expects.

A skill is the fit for her reusable instructions. Unless an administrator restricts it, users of Claude Desktop on third-party (3P) can create a skill, upload one, or ask Claude to save one.

In Claude Desktop 19.39161.1 or later, the **Add** menu on the **Plugins** page has no separate items for skills. Yuki creates or uploads her skill with **Create a plugin** or **Upload plugin** in that menu. If her administrator has set `skillCreationEnabled` to `false`, she can't create or upload skills in the app, and Claude doesn't offer to create or update them.